The prompt cache for Claude keeps cached prefixes separate by speed. A request running in fast mode (`speed: "fast"`) and a request running at standard speed do not share cached prefixes. As a result, a fallback from fast mode to standard speed, for instance after catching a rate limit error, produces a prompt cache miss: the standard request cannot read the prefix cached at fast speed.